The Presentation Pass Prompt of Anthropic's math-olympiad skill guides a fresh subagent through rewriting a verified proof. It lists six questions and tells the subagent to work through them in order: hindsight shortcuts, overkill, what to cut, lemma granularity, order, and step names. After the sixth, the prompt asks for clean LaTeX that follows the output template supplied in the same reference file, `presentation_prompts.md`.